**Background bash commands and cloud scheduled tasks in Claude Code**

A background bash command runs one shell command without blocking the Claude Code conversation, and it doesn't spawn an agent. A cloud scheduled task runs a session on a schedule in the cloud, not in parallel on your machine. Both features operate without you driving each step, yet they solve a different problem than splitting work across agents, which is the job of approaches such as subagents or agent teams.